On a Team or Enterprise plan, Claude Desktop users can reach every desktop extension in the in-app registry as long as no Owner has restricted access. To close that open access, an Owner or Primary Owner first blocks all extensions by default and then permits only those the team requires. The block comes from activating the desktop extension allowlist, which starts out off and needs an organization Owner to enable it by hand.